**Q: We ship both a web client and an iOS app on Zoom's Meeting SDK. How do I wire up a raise-hand button for webinars and keep its state in sync?**

The webinars reference in the Zoom plugin for Claude (Anthropic's knowledge-work-plugins repository) covers both platforms. On the web, call `client.raiseHand()` and `client.lowerHand()`, read the current state from `bRaiseHand` on `client.getCurrentUser()`, and watch `bRaiseHand` in the `user-updated` payload for changes.

```javascript
client.raiseHand();
client.lowerHand();

const myself = client.getCurrentUser();
console.log('Hand raised:', myself.bRaiseHand);

client.on('user-updated', (payload) => {
  if (payload.bRaiseHand !== undefined) {
    console.log(`${payload.userId} ${payload.bRaiseHand ? 'raised' : 'lowered'} hand`);
  }
});
```

On iOS, the two actions belong to the controller returned by `meetingService.getWebinarController()`.

```swift
let webinarController = meetingService.getWebinarController()
webinarController?.raiseHand()
webinarController?.lowerHand()
```